To get the content of a particular skill version out of the Claude API as a zip archive, send a GET request to that version's `content` path, `/v1/skills/{skill_id}/versions/{version}/content`. The operation is called Download Skill Version Content, and the Claude API reference lists it among its beta endpoints.